An IT administrator at a franchise company looks after the Zoom sub accounts of its branches. After a round of test calls, he wants a script that finds the leftover recaps and removes them.

Among Zoom's classic OAuth scopes, the permission for this is `meeting_summary:master`. The reference in the Zoom plugin for Claude (anthropics/knowledge-work-plugins) describes it as "View and manage sub account's user meeting summaries" and associates three APIs with it: Get a meeting or webinar summary, List an account's meeting or webinar summaries and Delete a meeting or webinar summary. Of the three `meeting_summary` scopes listed, it is the only one that includes the delete call; `meeting_summary:read` covers getting, and `meeting_summary:read:admin` covers getting and listing. His script would list the summaries, inspect each with the get call and delete the test ones.